**Q: I'm writing a test that asserts the Security posture API response mirrors the claude.ai page row for row. Reasonable?**

That assertion can fail even when nothing is broken. Three views of this data exist: the Security posture page in claude.ai Organization settings (headed Security Center), the Compliance API's Security posture results endpoint, and the Activity Feed. They do not always show the same thing.

The reason lies in the endpoint's response, which leaves out some controls and some attestations, the statements people record about how the organization stands on a control. A control or attestation that you see on the page may therefore be missing from the response. Write the test so that it tolerates those gaps, and allow for them too when you check stored feed events against current results.